**Enabling `/big-bets` for a Team plan**

On a Team plan, an Owner is the person who can switch on `/big-bets`, the Claude Code command in public beta that ranks large jobs by their estimated worth. The Owner goes to **Organization settings > Claude Code** at https://claude.ai/admin-settings/claude-code and enables the toggle named **Big bets**. The sign that this step is needed is the following message:

```text
Ask your admin to turn on /big-bets
```